Because an ordinary rate limit and an exhausted monthly tier spend cap both produce HTTP 429 with type `rate_limit_error` on the Claude Messages API, the type alone cannot distinguish them. The spend cap response states in its message when access will be regained (a date at 00:00 UTC), and code can recognize it by `error.details.error_code` being `enforced_spend_limit_reached`. This Python function checks a parsed JSON error body:

```python
def hit_spend_cap(body: dict) -> bool:
    details = body.get("error", {}).get("details") or {}
    return details.get("error_code") == "enforced_spend_limit_reached"
```